A data engineer at a subscription business notices that three teams each compute "customer health" differently, and each pastes its own formula into chats with Claude. A better home for the formula is a Unity Catalog (UC) function, a custom Python or SQL function that an organization creates in Databricks for calculations, data transformations or API integrations.

Claude's Databricks integration can execute these functions through the Functions Server, which is added as its own connector. Because the logic is defined once, custom functions provide consistent calculations, and Claude can apply the same health score across analyses. Organizations using the integration should consider adding UC Functions for their standardized metrics. Users signed in with their own Databricks accounts need permission to use a function before Claude can run it for them.